**My impression is that the Copilot Money connector for Claude is really just for budgets and doesn't touch investments. Am I wrong?**

You are mistaken on that. The Copilot Money connector lists nine investment tools. Holdings are covered by `get-investment-holdings`, `get-investment-aggregated-holdings`, and `get-investment-holding-price-history`. For allocation and balances there are `get-investment-allocation` and `get-investment-balance-history`. Performance and benchmarks come through `get-investment-performance`, `get-investment-benchmarks`, and `get-investment-benchmark-performance`, and the last is `get-investment-top-movers`. Since the connector is currently read-only, Claude uses these to view investment data held in Copilot Money.